**Handing a conversation to a teammate's process**

Suppose one engineer's script opens a threaded conversation and a colleague's job, running as a different user, tries to add a turn. The second request fails, because a message thread (Claude API beta) can be continued only by whoever created it. A different service account, workspace or organization fails in the same way, and a thread begun with a workspace key (legacy) requires that same key throughout. The equivalent rule on Claude Platform on AWS is to sign with credentials for the creating IAM role or IAM user. The failure is a 404 with the code `thread_not_found`.